A new subagent tool description for Claude Fable 5.2 tells the model what a subagent adds to the session's cost, when delegating is worthwhile and when it is not, and how to brief any subagent it starts. Should over-delegation continue, expand the part about what a subagent costs in the harness and test the result. At `high` effort, Anthropic found that a longer, cost-focused description produced roughly half as many subagents as a shorter one.